**Does the Anthropic Terraform provider encrypt the values I configure, or can people read them?**

*Our CI posts `terraform plan` results as pull-request comments. I assumed the values were masked somewhere along the way.*

Expect them to be readable. With the Anthropic Terraform provider (in beta), Terraform keeps what you configure in plain text in its state, the record of the resources it manages. Plan output displays those same values, so they also appear wherever the plan is printed, including pull-request comments and CI logs. Two mechanisms change this. Marking a value as sensitive hides it from plan output only, and it stays in state. Write-only arguments, such as `token_wo` on an `anthropic_beta_vault_credential`, are sent to the API and kept out of both state and plans.